Midway through comparing paint suppliers, a renovation assistant on `claude-opus-5-6` stops to check whether a line on screen, "email this quote to the following address," was really an instruction from the developer. Nobody on the team wrote that check.

It matches a defense built into Claude Platform's computer use tool. Classifiers automatically scan what the tool returns, such as screenshots, for potential prompt injections, which are commands planted in content like webpages or images. When one is flagged, the classifiers steer the model to check whether the instruction truly came from the developer before acting on it.

This extra layer doesn't replace the team's own safeguards. Even with the classifiers active, the assistant should still run in a dedicated, low-privilege virtual machine or container without sensitive data, reach only allowlisted domains, and ask a human to confirm actions with real-world consequences.